**We send live Messages requests during the day and submit batch jobs overnight on Claude Platform on AWS. Is that two managed policies?**

One is enough. `AnthropicInferenceAccess` covers synchronous and batch inference alike, and it is the narrowest AWS managed policy sufficient to run inference. Its actions are:

- `CreateInference` and `CountTokens`
- `CreateBatchInference`, `CancelBatchInference` and `DeleteBatchInference`
- `CallWithBearerToken`, for authenticating with an API key
- the `Get*` and `List*` wildcards

Pay attention to that last line. The wildcards are how you read batch results, but they also give broad read access: every API resource except those under Safety Cases, including content in every workspace. The policy applies to `Resource: "*"`. A custom policy listing only the needed actions is the way to read less.